**Q: New here and curious about the MCP work on Tasks and server events. How often does that group meet, and where do I find the schedule?**

The Model Context Protocol (MCP) Tasks and Events Working Group meets once a week. The meeting is called the Working Session, it lasts 30 minutes, and its purpose is technical discussion and proposal review. Meetings are published at meet.modelcontextprotocol.io, so that is the place to check for the schedule. The Working Session is the only meeting the group's charter lists. The group works on Tasks, MCP's foundation for durable asynchronous execution, and on server-initiated notifications to clients.